**Prose versus structured JSON for a Claude Agent SDK agent**

Prose and structured JSON are the two output formats to weigh for a Claude Agent SDK agent, and each suits a different consumer. Prose is better for human review, because a 200-word briefing with nuance doesn't compress into five fields. JSON, which the SDK's structured outputs feature validates against a developer-defined schema, is better for automation. When the output feeds a pipeline, structure is what's wanted.